**The `Expected proof record:` line**

`Expected proof record:` is printed on every run of `mcp-publisher login dns` or `mcp-publisher login http`, the domain-based logins for the official MCP Registry (in preview). An example:

```text
Expected proof record:
v=MCPv1; k=ed25519; p=CmELkdW27Q+pySZRD1ezkXAG/SbeDhGWAjtuKKMKixg=
```

The published MCPv1 record has to agree with this output in two fields: `k=`, the algorithm, and `p=`, the public key. Following a key rotation, run the login command again so that the comparison uses the newly derived public key.